A paralegal has twenty citations to check by Friday and time for perhaps half. Bracketed labels trail each one, and she is tempted to delete them so the report reads more cleanly.

Those labels are source tags, and the gap-surfacer skill in the regulatory-legal plugin of Anthropic's claude-for-legal repository depends on them. They are carried forward from upstream skills and show where each citation originated. Two examples:

```
[Federal Register]
[web search — verify]
```

The tags also tell her where to begin. According to the skill, `verify` tags carry higher fabrication risk and should be checked first, so a citation marked `[web search — verify]` goes ahead of one marked `[Federal Register]`. The untagged-for-verify ones still need confirming, since the tracker's citations are AI-generated and unchecked against a primary source. On removal, the skill's instruction is direct: "Never strip the tags when surfacing gaps."